An app that has not fully configured the SharedArrayBuffer/gallery-view prerequisites should start its embedded Zoom meeting in speaker view. That recommendation comes from the Zoom plugin's `zoom-meeting-sdk-web-client-view` skill, which covers Zoom Meeting SDK Web Client View, the full-page meeting interface. The choice is made at initialization, by including the following setting among the options passed to `ZoomMtg.init()`:

```javascript
defaultView: 'speaker'
```